**Q: I'm writing a switch statement over the `provider` field of Claude Desktop deployment config events. What values do I need to handle?**

Handle six values: `"bedrock"`, `"foundry"`, `"gateway"`, `"mantle"`, `"vertex"` and `"unspecified"`. The field belongs to the `claude_desktop_deployment_configuration_updated` activity in the Compliance API feed (`GET /v1/compliance/activities`), recorded when an administrator creates or replaces the configuration that tells members' Claude Desktop apps which inference provider to use. `provider` names the inference provider that the configuration selects after the update, so it reflects the resulting state and not the earlier one. If the update changed the provider itself, the path `inference.provider` appears in the activity's `identity_settings_changed` list.